**Model name routing in a Claude Code LLM gateway**

Model name routing is the mapping an LLM gateway keeps between each Claude model name developers use and an upstream model at the provider. Claude Code includes a model name, such as `claude-sonnet-4-6`, in each request, so every gateway serving Claude Code must provide this mapping. In most gateway products it takes the form of a model list or a routing table in the gateway's own configuration.